**A path that Google Cloud doesn't offer**

On Claude Models on Google Cloud (Anthropic managed), a request passes a Google Cloud check before it goes on to Anthropic. Calling a route that Google Cloud doesn't offer can't be repaired with any IAM role, so the path itself needs review; the sign is a 403 saying `Permission 'UNKNOWN' denied`. The two other checks for a 403 here are whether the project has `claude.googleapis.com` enabled and whether the caller's IAM role permits the request.